A turn that halts in Claude Managed Agents (beta) with async tools can leave its scripts in one of two states. After most stops, they remain open and continue with no time limit, and the thread stays `running` while they work, so runtime accrues. After certain other failures, the server ends the thread's scripts and closes their calls with error results. One example is a `session.error` event that ends the turn because of a safety check by Anthropic. Failures in this second group are errors that do not count as stops.